PlaintiffBench is the proprietary benchmark that Eve Legal, an AI-native platform for plaintiff-side law firms, uses to evaluate candidate models. It consists of around 420 test suites, and Eve runs them against every model that the company uses. Matt Noe, Eve's Co-founder and Chief Product Officer, described its role in Anthropic's case study: "We are only willing to move forward on a model when we have confidence in those benchmarks."